Priya manages desktop software for an engineering firm that runs Claude Desktop on third-party (3P). Her director wants to look back in a few months at how teams used the app, and her only record so far is a set of dashboard screenshots.

Claude Desktop on 3P can export session activity to the firm's own OpenTelemetry collector, at the address set in `otlpEndpoint`. To analyze usage later, Priya has her OpenTelemetry Collector write the export's logs to files. The file exporter writes them to a local folder, and the S3 exporter writes them to an S3 bucket. Both exporters are part of the OpenTelemetry Collector's contrib distribution, and she adds the one she picks to the collector's logs pipeline.

She limits who can open the files, because the records identify the user. With content capture on, they also hold content such as what people type and what Claude answers.